For the handover notes on a public library's reading-recommendation kiosk, a departing contractor must explain what decides the edition of Claude's interface that the kiosk speaks. Her draft guesses that it depends on the date the kiosk was last deployed.

The deciding factor is the major version of the Anthropic Python SDK that the kiosk runs. Each request to the Claude API uses an API version, and this SDK sends its requests under the API version that was current when its major version was released. The relevant date is therefore the release date of that major version. Version 2.0.0, for instance, is the first to use `2026-10-21`.

Her notes can tell the next maintainer to find the running SDK version, and with it the major version, this way:

```python
import anthropic

print(anthropic.__version__)
```